`design_project_deleted` is the activity type, with object name `DesignProjectDeleted`, that the Claude Compliance API uses to record the deletion of a Claude Design project. It is one of the activities listed by `GET /v1/compliance/activities`. The deleted project is identified by `design_project_id`, a string such as "design_proj_01HX...", and the entry also carries an `actor` field.